Tradespeople, restaurants, hotels, shops and services near the user are the kinds of French business that one Claude plugin says it can find. The method its marketplace listing describes is simple: a person states what they need, for example a restaurant or a hotel, and gets a selection of the most relevant businesses. That plugin is pagesjaunes, and these capabilities are the claims made on its Claude marketplace listing.